**Q: My Claude Haiku 4.5 agent has thinking enabled with a budget, yet I see no reasoning between its tool calls. Did I break something? I was also about to force a specific tool.**

Most likely nothing is broken. Extended thinking, the deprecated Messages API mode using `thinking.type: "enabled"` and `budget_tokens`, puts two restrictions on tool use, and you've met one and are about to meet the other.

First, thinking between tool calls needs a beta. Without it, the thinking happens at the start of the assistant turn and you won't see more between calls.

Second, forced tool calls return an error while extended thinking is on, so hold off on forcing that tool in any request that carries a budget.